`read_page`, a browser tool in the Claude Messages API, returns a structured accessibility tree of the page, or of the subtree rooted at `ref` when that field is given. The tree includes element references like [ref_7] that later actions can use as targets. Output is capped at 50,000 characters, and when that cap is exceeded the read should be narrowed with `ref` or a smaller `depth`.

```json
{ "ref": "ref_7", "depth": 5 }
```